**`servers/remove` in the MCP Inspector CLI**

`servers/remove` deletes an entry from the MCP Inspector's catalog of named servers, and it deletes the secrets stored for that entry as well. The entry is named with `--server`, and no connection to the server is opened. Only the writable catalog (`--catalog`, `MCP_CATALOG_PATH` or the default) can be changed, so the method is refused with `--config`.

```bash
mcp-inspector --cli --method servers/remove --server my-renamed-server
```